Rewriting a Python setup checker in Go, an engineer at a smart-home device maker gets stuck twice. She cannot find a method called `Retrieve` for reading which Anthropic organization the tool is connected to, and she cannot guess the struct name for list options.

Both answers lie in the Go SDK's naming for the Admin API, Claude Platform's organization-management interface under `client.Beta.Organization` (SDK releases from August 26, 2026 on). Organization info, which Python fetches with `.retrieve()`, is `client.Beta.Organization.Get(ctx)` in Go. It corresponds to `GET /v1/organizations/me`.

Parameter types follow the pattern `anthropic.BetaOrganizationUserListParams`, and `Limit` takes `anthropic.Int(10)`:

```go
params := anthropic.BetaOrganizationUserListParams{Limit: anthropic.Int(10)}
users := client.Beta.Organization.Users.ListAutoPaging(ctx, params)
```

Her checker calls `Get(ctx)` first to show the organization, then passes `params` to the member list.